**Q: We have about eight Claude Code slash commands that don't fall into obvious groups. I figure subfolders would be overkill and they can all sit in one directory. Agree?**

Agreed, and so does the command-development skill in Anthropic's plugin-dev plugin. It recommends a flat structure for 5-15 commands with no clear categories:

```
.claude/commands/
├── build.md
├── test.md
├── deploy.md
├── review.md
└── docs.md
```

A namespaced structure, with commands organized in subdirectories, is its recommendation for 15+ commands with clear categories. The skill also notes that `.claude/commands/` is a legacy format: new skills should use `.claude/skills/<name>/SKILL.md`, which is loaded identically and differs only in file layout.